A name and a URL describe an MCP server to an agent in Claude Managed Agents (beta), for example `github` and `https://api.githubcopilot.com/mcp/`. No token is included, because authentication belongs in a vault that the session attaches. Java code puts the pair in `BetaManagedAgentsUrlMcpServerParams` from `com.anthropic.models.beta.agents` and passes it to `.addMcpServer(...)` while building the agent with the Anthropic SDK.

```java
var githubServer = BetaManagedAgentsUrlMcpServerParams.builder()
    .name("github")
    .url("https://api.githubcopilot.com/mcp/")
    .build();

// On AgentCreateParams.builder()
.addMcpServer(githubServer)
```